Workspaces in iManage are the subject of four tools available to Claude. One is named for search, `search_workspaces`, while three use the `get_` prefix: `get_workspace_templates`, `get_workspace_profile` and `get_recent_workspaces`. Those four come from a list of 14 tools on the Claude marketplace page for iManage Work, which presents the iManage Work Connector for MCP.